**Claude Agent SDK: AirOps' development experience**

The Claude Agent SDK, a collection of tools that helps developers build agents on top of Claude Code, was adopted by AirOps for its agent runtime. AirOps CEO Alex Halliday compared it with previous orchestration frameworks, which he called brittle. In Anthropic's case study on the company he said: "Development with the SDK was straightforward and more powerful. Time to quality went from 60 hours to 5 hours."